So that the author of a pull request can track progress, each actionable item in a review is written as a checkbox. Locations are given as file:line references where possible, as in `file.py:42`. Jupyter notebooks are handled differently: an item points to a code snippet rather than a cell number, as in this template line:

```
- [ ] `notebook.ipynb` (in cell with `some_code = ...`) - Description
```

These three guidelines come from `.claude/commands/review-pr.md`, the `review-pr` command in the anthropics/claude-cookbooks repository.